**A colleague told me the Output.ai plugin for Claude Code gives you a handful of specialized agents rather than one general helper. Is that right, and which ones are they?**

Your colleague has it right. According to its listing in the Claude marketplace, the Output.ai plugin adds 5 specialist agents to Claude Code: a planner, a builder, a debugger, a prompt writer and a quality reviewer. Output.ai is a workflow development toolkit, and these agents are one part of it. The same plugin also supplies 40+ slash-command skills and a SessionStart hook that auto-loads Output SDK conventions.